**Q: Arguments for the TRES Finance bulk fiat price mutation?**

The mutation is `bulkFiatEdit`, which the tres-cost-basis skill of the TRES Finance plugin for Claude Code uses to override an asset's fiat unit price over a date range. Five arguments are required: `assetClassId` (Int), `currency`, `startDate`, `endDate` and `unitPrice` (Float). A sixth, `updateExistingFiat`, is an optional Boolean. To find the `assetClassId`, first query `assetClass` by symbol. The mutation returns `success` and `message`.

```graphql
mutation BulkFiatEdit(
  $assetClassId: Int!,
  $currency: Currency!,
  $startDate: Date!,
  $endDate: Date!,
  $unitPrice: Float!,
  $updateExistingFiat: Boolean
) {
  bulkFiatEdit(
    assetClassId: $assetClassId,
    currency: $currency,
    startDate: $startDate,
    endDate: $endDate,
    unitPrice: $unitPrice,
    updateExistingFiat: $updateExistingFiat
  ) {
    success
    message
  }
}
```